# Extension points in Claude Code 2.1.163

Claude Code can be customized with plugins, skills, hooks and MCP servers. Version 2.1.163, released on June 4, 2026, changed something in each of these four areas.

## Skills

Authors of skills received a new escape syntax for command bodies. Writing `\$` produced a literal `$` in front of a digit. A body that needed to mention a price of five dollars could therefore be written like this:

```
The sample plan costs \$5.
```

## Hooks

Stop and SubagentStop hooks became able to return a field named `hookSpecificOutput.additionalContext`. Text returned there reached Claude as feedback and kept the turn going, and the result was not labeled a hook error. The release named these two hook types for the change.

## MCP servers

MCP servers that communicate over stdio began receiving the same `CLAUDE_CODE_SESSION_ID` value that hooks and Bash commands received when a session was reopened with `--resume`. A server, a hook and a shell command in the resumed session therefore shared one identifier.

## Plugins

A new command, `/plugin list`, printed the plugins that were installed. Adding `--enabled` restricted the list to the enabled ones, and adding `--disabled` restricted it to the disabled ones.

An author who relies on any of these behaviors can run `claude --version` to confirm that the installation is 2.1.163 or later.